**How the browser-use-demo builds on Microsoft Playwright**

The browser-use-demo is a quickstart in Anthropic's anthropics/claude-quickstarts repository on GitHub. It is a reference implementation for browser automation with Claude using Playwright, and some of its files were derived from or inspired by Microsoft's Playwright source code. The demo records this in a CHANGELOG.md titled "Modifications to Microsoft Playwright Source", which tracks every modification to such files. Three files are listed, and each has a first entry dated 9/23/25.

The first is `browser_use_demo/browser_tool_utils/browser_dom_script.js`. Its origin is a specific Playwright file, `packages/injected/src/ariaSnapshot.ts`. The demo adapted Playwright's accessibility tree generation for use with the browser tools API. The script extracts the tree, tracks element references, filters by visibility, and produces YAML-formatted output.

The second, `browser_use_demo/browser_tool_utils/browser_element_script.js`, has a looser link. The changelog gives its origin as Playwright's element interaction patterns rather than a single file. It implements logic for finding elements and interacting with them, inspired by the way Playwright handles reliable element targeting and coordinate calculation.

The third is the Python file `browser_use_demo/tools/browser.py`, whose listed origin is Playwright's click emulation implementation. Its click emulation methods were developed with reference to Playwright's code during debugging, with the aim of making mouse interactions reliable.

The changelog therefore describes three kinds of relationship: the DOM script was adapted from a named file, the element script was inspired by an approach, and the click methods were written with Playwright's code as a reference.